While helping a customer connect its own Amazon S3 bucket, a developer on a podcast-editing product is asked whether the connection test can touch real transcripts. Under Enterprise Frontier Safeguards (EFS) on Claude Platform, the Terraform setup file gives the setup check a separate source identity (a purpose label set when assuming a role) on the transcripts role: `anthropic-efs-transcripts-check`. Its S3 access is limited to `transcripts/test-setup/*`, through three statements:

- `SetupCheckWritesItsProbe` allows `s3:PutObject`, provided the write asks for `aws:kms` encryption (SSE-KMS), names the bucket key's ARN and carries `If-None-Match`.
- `SetupCheckListsItsProbe` allows `s3:ListBucketVersions` for that prefix.
- `SetupCheckRemovesItsProbe` allows `s3:DeleteObject` and `s3:DeleteObjectVersion` there.

The check can thus write a probe object, list its versions and clean it up. Objects elsewhere under `transcripts/` fall outside what this identity is granted in S3.